# Worked example: running /first-week-plan for a London hire

An HR team keeps its handbook, leave addenda, onboarding template and hiring manager's notes in a Claude project, which is a space whose files and instructions are used by every chat started there. The team has also saved a skill, meaning a stored set of instructions for one task, called first-week-plan. It follows the example in Claude Academy's HR tutorial. A Senior Data Engineer is starting in London on Monday 21 September.

**Prepare.** The HR partner replaces the hiring manager's notes in the project with the notes for this hire.

**Start the skill.** In a new chat in the project, she types:

```
/first-week-plan
```

That command runs the skill, whose job is to draft a first-week plan from the team's template.

**Supply the inputs.** The skill's first step is to ask for four details: name, role, location and start date. She gives the hire's name, "Senior Data Engineer," "London" and "Monday 21 September."

**Let it build.** Three sources feed the plan. The team's onboarding template is one, the hiring manager's notes are another, and the third is the leave addendum that matches the location she entered, in this case the one that applies to London.

**Read the result.** The skill's instructions call for open items to be marked as still to confirm, for the files used to be cited, and for assumptions to be listed at the end. She uses each of these in her review. She opens every cited file to check dates, names and systems, confirms that the right addendum was used, reads the assumptions for missing context, and asks the hiring manager about each item marked "to confirm." Anything wrong gets corrected by telling Claude in the same chat.